Whether an Anthropic telemetry destination receives traces is reported as a single true-or-false value. Turning traces off leaves the rest of the configuration in place, because a destination with the value false holds on to its other settings. In the Anthropic Terraform provider, the `anthropic_beta_telemetry_destinations` data source returns this Boolean for every destination it lists, as the read-only attribute `items.traces.enabled`.